**Is there a way to tweak a single setting in Anthropic's Commercial Counsel plugin without sitting through the setup interview again?**

Yes. The commercial-legal plugin (titled Commercial Counsel) in Anthropic's claude-for-legal GitHub repository includes a skill named `customize`, which you run as:

```
/commercial-legal:customize
```

It changes one item in your commercial contracts practice profile, the record of your team's playbook and preferences that the cold-start interview writes on first use. You skip repeating that whole interview, and you do not have to hand-edit YAML. As an argument, the skill takes either a section name or a description of what you want to change; its argument hint reads "[section name, or describe what you want to change]".